**Back when I last looked, I figured schema-enforced JSON was something only Anthropic's direct API offered. Our company goes through Microsoft Foundry. Out of luck?**

You're covered. Structured outputs, which make Claude's responses follow a JSON schema that you provide, are available on Microsoft Foundry and on six other platforms:

- Claude API
- Amazon Bedrock
- Amazon Bedrock (bedrock-runtime)
- Claude Platform on AWS
- Claude Models on Google Cloud (Anthropic managed)
- Claude Models on Google Cloud (Google managed)

On these platforms the feature is offered through the Messages API, for all models. Claude Managed Agents is a different matter: structured outputs are not available there.